A graduate student wants to try an agent that searches a database in several ways, but she has no budget for a database subscription. She assumes that vector search and graph queries will push her into a paid plan before she has seen anything work.

The Claude Cookbook's MongoDB Atlas recipe for Claude Managed Agents has no paid-tier requirement for the database. A free Atlas M0 cluster runs everything in it: vector search, full-text search, hybrid search with `$rankFusion`, and graph traversal.

She needs three things:

- Python 3.11+.
- Anthropic API access, meaning an Anthropic API key.
- A MongoDB Atlas cluster, with its SRV connection string set as `MONGO_URI`.

The recipe also expects Python and `pymongo` basics plus passing familiarity with the Claude API. If she has no cluster yet, the partner notebook `rag_using_mongodb.ipynb` walks through creating a free one.